A mobile app developer, Aiko, wants to pause her Claude Code plugin's automation by changing one word in a file, without deleting anything.

The plugin-settings skill in the plugin-dev toolkit shows how a hook, a script that a plugin runs on events, can respect such a switch. The example first stores the frontmatter of the settings file (the YAML between the `---` lines) in a variable, then reads one setting from it:

```bash
FRONTMATTER=$(sed -n '/^---$/,/^---$/{ /^---$/d; p; }' ".claude/my-plugin.local.md")
ENABLED=$(echo "$FRONTMATTER" | grep '^enabled:' | sed 's/enabled: *//')

if [[ "$ENABLED" == "true" ]]; then
  # Hook is active
  # ...
fi
```

Here `grep '^enabled:'` finds the line that starts with the key, and `sed 's/enabled: *//'` strips the key and following spaces, leaving the value. The hook's logic runs only when that value equals `"true"`, so Aiko's `enabled: false` skips it.